**We might buy Claude through a cloud provider instead of the direct API. Which ones can we reach from TypeScript?**

Beyond the direct Claude API, the Anthropic TypeScript SDK supports five cloud offerings. Each has its own npm package and client:

- Amazon Bedrock uses `@anthropic-ai/bedrock-sdk`, with the `AnthropicBedrockMantle` and `AnthropicBedrock` clients.
- Claude Platform on AWS uses `@anthropic-ai/aws-sdk`, with `AnthropicAws`, available in beta.
- Claude Models on Google Cloud (Google managed) uses `@anthropic-ai/vertex-sdk`, with `AnthropicVertex`.
- Claude Models on Google Cloud (Anthropic managed) uses `@anthropic-ai/google-cloud-sdk`, with `AnthropicGoogleCloud`, a beta client.
- Microsoft Foundry uses `@anthropic-ai/foundry-sdk`, with `AnthropicFoundry`.

AWS and Google Cloud each appear twice, so confirm the exact offering before you install a package.